**I keep a running list of code changes I want made, but I'm buried in something else this week. Can I just hand them to Claude Code and look later?**

You can, and that is one of the things Claude Code cloud sessions are suited to. A cloud session runs on cloud infrastructure using your GitHub repositories, and Claude keeps working after you leave the page. Start the changes on your list in the cloud, then review what came back whenever you have time. This lets you group similar jobs into a batch, or delegate work during the hours when your attention belongs to another project. It works best for items you can describe clearly up front, since you won't be there to redirect Claude.